**A tool any employee could use on day one**

Giving every employee a secure AI interface from the first day was the goal, and an API build did not fit it, since that route demanded engineering resources and would mainly have served technical users. Jamf compared several enterprise AI platforms against five criteria: ease of adoption, cost, administrative controls, data privacy and model quality. The product that could be deployed immediately and whose controls matched Jamf's SOC 2 and ISO-27001 compliance posture, according to Anthropic's case study, was Claude Enterprise.